`claude_project_id` is the dimension of the Claude API's beta endpoint `GET /v1/organizations/analytics/usage` that identifies the claude.ai Project usage ran in. It returns the Project ID, for example `claude_proj_...` or `chan_...`, and never the Project name. Only Claude Enterprise organizations have it, and where an organization can't use the dimension, a request that groups or filters by it receives a 400. Grouping by `claude_project_id` also can't be combined with `group_by[]=rbac_group_id` or with the `rbac_group_ids[]` filter, which work on RBAC groups (teams).